Claude API beta headers open up experimental features and new model capabilities before those become part of the standard API. One example is `user-profiles-billing-2026-10-01`, the required header for Linked billing, the Claude Platform OAuth feature that lets customers pay for Claude usage in your product from their own Claude organization. In that case the header is needed only on requests that send the `billing_policy` field.